Summary stats are the second part of the Claude for Legal dashboard template in Anthropic's claude-for-legal repository: the counts that matter, color-coded. The template calls this "the most valuable line" of a dashboard and says to make it scannable. Its sample gives a total, counts by severity and the number of items due this week:

```
40 findings: 🔴 3 blocking · 🟠 8 high · 🟡 15 medium · 🟢 14 low — 6 due this week.
```